**The stored record of one deployment execution**

In Managed Agents on the Claude API, a single execution of a deployment is captured in a record that persists and is append-only. A developer can read that record by calling the beta endpoint Get Deployment Run with the run's identifier, at `GET /v1/deployment_runs/{deployment_run_id}`. The response body has the object type named `BetaManagedAgentsDeploymentRun`.